The path `/bin/bash` is a fixed host requirement for every prebuilt worker that serves a `self_hosted` environment in Claude Managed Agents (beta). It applies to the `ant` CLI worker and to the SDK workers alike. The worker's `bash` tool launches the shell from that location and never searches `PATH`, so a Bash binary installed in some other directory does not count, even if `PATH` lists that directory. The host itself must run Linux or macOS.